Sam has been asked to show the accounts, purchasing and HR teams what they could ask an AI assistant about company paperwork, and he needs a few realistic sentences for his demo.

The PaperOffice plugin listing in the Claude marketplace offers five under "Try asking Claude":

- "Which supplier invoices are due this month?"
- "Find our lease agreement and tell me the last day for notice."
- "Check this delivery note against the order."
- "Start our approval workflow for the new invoices."
- "Redact the personal data in these HR files before I share them."

They span looking up due dates, finding a contract, comparing two documents, starting a workflow and redacting files. The requests are meant for Claude once a company's PaperOffice account is connected, with Claude working on the documents where they are stored.